**Which web search options am I giving up if I pick Claude Managed Agents over the Messages API?**

*We're choosing between the two for a market research assistant.*

Three things are absent from web search in Claude Managed Agents: `max_uses`, `citations` and `cache_control`. If your assistant depends on `max_uses`, the setting that caps the number of searches in a turn, or on `citations`, weigh that before you commit.

Setup runs the other way. Managed Agents ship web search as part of the agent toolset, switched on by default, so there is nothing to add before the agent can search. With the Messages API you add a `web_search` tool to the request's `tools` yourself, and settings such as `max_uses`, domain lists and `user_location` go on that tool.